A developer at a property-management startup tests a maintenance-ticket MCP server on a plain virtual machine, with plans to move to Kubernetes later. She needs to control where the generated certificates land in each environment.

With MCP tunnels on Claude Platform (research preview), the `--output` flag decides that. Both `setup init` and `setup renew-cert` accept it, in one of two forms: `dir:/path` for a directory or `k8s-secret:NAME` for a Kubernetes Secret.

On the virtual machine the flag is required, because the command isn't running in a Kubernetes pod:

```bash
docker compose run --rm setup renew-cert --output dir:/path
```

Inside a Kubernetes pod, the setup binary auto-detects its surroundings and defaults to `k8s-secret:mcp-tunnel`. A Helm deployment uses a different name: the chart passes `k8s-secret:<release>`, so she should look for a Secret named after her release.